**Decision Guide: Claude Opus 5.6 or Claude Sonnet 5.6?**

Four questions help in choosing between Anthropic's Claude Opus 5.6 and Claude Sonnet 5.6.

**Is the job long and complex?** If so, consider Opus 5.6. By Anthropic's account, it can work for hours with little steering, and the jobs Anthropic cites are auditing a large codebase and following an outage back to its root cause.

**Is the work routine and plentiful?** Sonnet 5.6 is the model built for that pattern. Anthropic positions it for everyday coding and professional work, particularly high-volume tasks such as bug fixes, report drafts, and form filling. Anthropic also stated, when announcing the model, that thinking is now always on in Sonnet 5.6.

**Which plan is in use?** A paid plan offers both models, in the Claude apps as well as in Claude Code. On the Free plan, the model on offer from this pair is Sonnet 5.6, and it is used through the Claude apps.

**Is Zero Data Retention (ZDR) part of the decision?** Anthropic offers Opus 5.6 with ZDR under specific conditions. The customer has to be an eligible enterprise customer, and the access has to come either through the Claude Platform or through cloud platforms that have a relationship with Anthropic or its partners.

Putting the first three answers together, a paid-plan developer working in Claude Code could give a codebase audit to Opus 5.6 and a queue of bug fixes to Sonnet 5.6.